A finance controller at a logistics company receives a cloud bill each month that she can't explain. She would rather ask questions about it in ordinary language than wait for an analyst to work through spreadsheets.

Pelanor builds a product for that need. It is a small software company based in Europe, and it offers an AI-powered FinOps platform, meaning a tool for understanding and managing cloud spending. According to Anthropic's Pelanor case study, the platform uses Claude, through the Claude Platform, to help enterprises understand their cloud spending instantly. The method is real-time natural language conversation in place of manual analysis. The controller would put her question to Claude on Pelanor's platform and continue with follow-up questions. Pelanor first chose Claude 3 Opus and later adopted newer releases, including Claude 4 Opus.